**Encrypted and unencrypted Hardware Buddy devices**

Hardware Buddy devices, the maker hardware that pairs with the Claude desktop app over Bluetooth LE, may be either encrypted or unencrypted. The desktop app supports both kinds and connects whether or not the device requests link encryption. Skipping encryption carries a risk, however. Transcript snippets and tool-call hints flow over this link, so an unencrypted device is sniffable by anyone in radio range with a cheap nRF dongle.